**From pasting documents to automatic pulls with Box**

Pasting documents by hand is the fallback when Box is not connected, and automatic document pulls are the gain from connecting it. The steps depend on the product in use. Claude Code users add the Box MCP either to their config or through `/mcp`, while Claude Cowork users go to Settings → Connectors → Add → Box → sign in. These directions are the example phrasing that Claude is given in the cold-start-interview skill of the corporate-legal plugin, from Anthropic's anthropics/claude-for-legal repository.